When an MCP tool's input should contain only the fields its schema declares, extra fields need to be forbidden. The mcp-builder skill in the anthropics/skills repository handles this in its Node/TypeScript server guide, which targets v1 of `@modelcontextprotocol/sdk` and serves only projects already depending on that version. After closing the Zod object definition, the guide says to call `.strict()`.

```typescript
z.object({
  email: z.string()
    .email("Invalid email format")
}).strict();
```